**`CLAUDE_CODE_RESUME_PROMPT` in Claude Code**

`CLAUDE_CODE_RESUME_PROMPT` replaces the continuation message that Claude Code sends to Claude. That message is used in two situations. The first is when `CLAUDE_CODE_RESUME_INTERRUPTED_TURN`, which resumes a session that ended mid-turn, continues the interrupted turn instead of resending its prompt. The second is when you resume a deferred tool call with `-p`, the non-interactive flag. The default text is `Continue from where you left off.`, and an empty string falls back to that default.